Customers of a network-design review tool upload topology diagrams as pictures, along with hundreds of device configuration files. The developer, at a verified organization, wants the model to read all of it together and hand back the diagram with weak spots circled in red.

Claude Mythos 5.2 covers the reading but not the drawing. It takes text and images as input, so the diagrams and the configuration text can go into the same request, and its context window (the amount of material one request can hold) is 1M tokens. Its output is text only. The tool should ask for a written list of weak spots and draw the circles in its own code. Each reply on the synchronous Messages API can run to 128K tokens. The model ID on the Claude API is `claude-mythos-5-2`, and access requires verification through one of Anthropic's programs.